Augment Code's leaders set out their plans in Anthropic's case study on the company's use of Claude on Google Cloud. Co-founder Scott Dietzen said, "Our vision from the outset was to augment, not replace human software engineers. Humans have a deep understanding of how software should evolve to meet business needs." CTO Igor Ostrovsky added, "We're building agents that can accomplish larger tasks independently while gaining deeper understanding of organizational knowledge and data."